The dashboard importer that a data engineer maintains crashes whenever a record lacks a key, so she has wrapped every field lookup in a fallback. A schema pattern from the Claude Cookbook vulnerability detection agent (Claude Agent SDK for Python, April 22, 2026, run with `claude-opus-4-7`) addresses this at the point where the JSON is produced. Every key is listed in `required`, so the model never silently drops a field, and "not applicable" is expressed as `null`, so the model doesn't have to guess which fields are optional.

```python
"recommendation": {"type": ["string", "null"]},
```

```python
"required": ["id", "category", "severity", "file", "description", "recommendation"],
```

A finding with no recommendation yet still carries the `recommendation` key, set to `null`. The one field that cannot be null is `severity`. Since the schema reaches the model through the prompt, production code should still validate with `jsonschema` and retry on failure.